At a small software company, the marketing coordinator cannot publish anything until her manager has read it. The manager likes to review in a spreadsheet, and afterward he always asks whether the posts brought in any customers. She needs a dated plan, a file he can open, and results to report.

The Claude marketplace listing for the plugin Social Media & Scheduling - Automations.app describes all three. It says the plugin builds a social scheduling calendar, exports a review-ready CSV, and tracks clicks, signups, and sales. The calendar gives her the plan for scheduling posts. The CSV, a comma-separated values file that spreadsheet programs open, is what she can hand to her manager for review. Clicks, signups, and sales are the three measures the listing names, and they speak to his question about customers.